Assets in Zoom Contact Center are handled under `/contact_center/asset_library/assets`, and the categories for assets are handled under `/contact_center/asset_library/categories`. Both resources support list, create, get, update and delete, with updates sent as PATCH requests. These endpoints are part of a group of 12 operations that the Zoom Contact Center API tags as Asset Library, a count given in `contact-center.md`, the reference file of the Zoom plugin for Claude.